**Worked example: a system prompt for a large contract review**

A team uses Claude Managed Agents (beta) to review 200 contracts, and completeness matters to them. Their agent has dynamic workflows enabled, so it can write a workflow and start a run in which other agents do the reading. It has no `bash` tool. The agent builds its workflow from the prompt, which means the prompt can dictate how the run proceeds as well as when it starts:

```text
You review contracts. When you're asked to review more than a few contracts, start a workflow run that reads them in parallel and combines the findings. Review one or two contracts yourself, without a run.
In a run, use one agent per contract. Then have a second agent review every contract, not only the flagged ones, and look for what the first one missed. Anything that fails review is redone and reviewed again.
One agent failing must not fail the run. List a contract whose agent failed as not covered.
Take the current time inside the workflow and give the date and time to every agent.
Give the run a one-hour time limit.
```

The second line asks for a second look, which fits because this is review work where an overlooked clause is costly.

Line three handles failures: the run should carry on, and the report shows which contracts have no result.

The fourth line exists because a run's agents have no knowledge of the date or time. At present the workflow itself can read the clock, in UTC, so the missing `bash` tool is no obstacle. The API doesn't promise this clock access.

The last line shortens the default lifetime of 24 hours. The team expects about 15 minutes of work, and one hour follows the rule of asking for a few times the expected duration while staying under 24 hours.